**Reaching a restricted MCP server on someone's behalf**

When a client has to call a restricted server for a resource owner, the Model Context Protocol (MCP) handles the need in its transport layer. The flow that makes such requests possible is written for transports based on HTTP, and the document that lays it out is the MCP authorization specification, version 2026-07-28. Implementations are not obliged to offer authorization at all.